Check the installed `mcp` version before running Python code that exposes a Model Context Protocol (MCP) server's tools as Claude Managed Agents (beta) custom tools. Such code relies on this line:

```python
from mcp.client.streamable_http import streamable_http_client
```

Releases before 1.24 called the function `streamablehttp_client`, and the rename in 1.24 is why the requirement has a version floor. The command that brings in both the Anthropic SDK with MCP support and a new enough MCP SDK is `pip install "anthropic[mcp]" "mcp>=1.24"`.